**A deny on file actions locked us out of user profiles**

*We added a Deny for `aws-external-anthropic:*File` on Claude Platform on AWS. Now profile edits fail, and people can still list files. The capital F should have prevented that, surely?*

Capitalization makes no difference, because IAM compares action names case-insensitively. "Profile" ends in the letters "file", so your pattern also catches `CreateUserProfile`, `GetUserProfile`, `UpdateUserProfile`, and `DeleteUserProfile`. Listing still works for the opposite reason: `ListFiles` ends in "files", which the suffix misses. Of the Files API actions, the pattern covers only `CreateFile`, `GetFile`, and `DeleteFile`.

Drop the suffix pattern and name all four, whether you are granting or denying:

```text
aws-external-anthropic:CreateFile
aws-external-anthropic:GetFile
aws-external-anthropic:ListFiles
aws-external-anthropic:DeleteFile
```